While sketching an architecture diagram for her team, Mei drew an arrow straight from Claude to her weather server and labeled it "runs the forecast lookup." A reviewer asked whether Claude really executes her code.

The arrow needs redrawing. In the Model Context Protocol (MCP) tool-calling flow, choosing and executing are separate jobs. Claude analyzes the available tools and decides which one, or which several, to use. The client is the part that carries out the chosen tool, and it does so through the MCP server. Afterwards the results are returned to Claude, which words the response.

For the weather server in the "Build an MCP server" tutorial, connected to Claude for Desktop, Mei's diagram should show Claude selecting `get_forecast`, the client executing it via the `weather` server, and the result traveling back to Claude.